**My vendor runs on Claude and asked me to set up an encryption key. The cloud guide wants an Anthropic organization ID, and we happen to have our own Anthropic account. Do I use ours?**

Use the vendor's. When you are the customer of a platform that uses Enterprise Frontier Safeguards (EFS) on Claude Platform, enter the organization ID the vendor gave you wherever the AWS KMS, Google Cloud KMS, or Azure Key Vault guide asks for an Anthropic organization ID. That holds even though your company has one of its own.

Skip the parts headed "In Claude" and anything about the Claude Console, since the vendor handles those. Where the guide tells you to contact Anthropic, contact the vendor instead.